**Several background tasks finish together: which result holds the answer?**

If three background-task completions are queued at once, Claude Code can reply to all three in one turn instead of running three turns. The TypeScript Agent SDK app still receives three `SDKResultMessage` objects, one per completion, each with `origin: { kind: "task-notification" }`. The third carries the turn that covers all three completions. The first two come in order, are empty and show `num_turns: 0`.